An advertiser who wants to create, manage and report on Spotify Ads without leaving Claude can find a plugin for that purpose in the Claude marketplace. Its name is Spotify Ads by Markifact. The listing describes the approval rule in one sentence: "Every change waits for your approval." The person using the plugin therefore signs off before any change goes ahead.